**`styles.variables` in Claude's `hostContext`**

`styles.variables` is a field of `hostContext`, the object Claude passes to an MCP App during the `connect()` handshake. It contains CSS custom properties in seven families: `--color-background-*`, `--color-text-*`, `--color-border-*`, `--color-ring-*`, `--font-*`, `--border-radius-*` and `--border-width-*`. An app styles its text and borders with these host properties so that it blends into the Claude conversation.